A billing specialist at a small orthopedic practice keeps Claude open most of the day for drafting letters and notes. Several times an hour she has to stop and go elsewhere to find out where a submitted insurance claim stands, and she wonders whether she could ask that question in the same place she is already working.

Substrate Claim Status addresses this. It is a plugin listed in the Claude marketplace under the tagline "Check healthcare claim status in Claude," and its listing says it lets users check healthcare claim status without leaving Claude. She would add it from the listing page using the "Add to Claude" button. One condition applies before it is of any use to her: a Substrate account is required, so she needs one in addition to the plugin itself.